`claude_code_self_hosted_runner_order_to_registered_seconds` and `claude_code_self_hosted_runner_order_to_first_session_seconds` are Prometheus metrics of an on-demand Claude Code self-hosted runner, a process that executes cloud sessions on your hosts. Both start the clock when Anthropic issues the work order. The first stops when Anthropic accepts the runner's registration, and the second stops when Anthropic assigns the runner its first session. A standby runner that `--min-idle` starts doesn't have the second metric. Each requires Claude Code v2.1.330 or later. Self-hosted environments are in public beta on Team and Enterprise plans.